At a hackathon, Wei wired a seating-chart widget to Claude with a few dozen lines of his own `postMessage` code. His team now wants to release it to real customers and asks whether that home-made messaging layer should stay.

For a production MCP App, the kind of widget Claude renders in an iframe when it calls a tool, the recommended choice is the `App` class from the `@modelcontextprotocol/ext-apps` SDK. It handles the full host request surface, whereas a minimal hand-written bridge silently drops requests the host sends to the widget. The setup in TypeScript is short:

```ts
import { App } from "@modelcontextprotocol/ext-apps";

const app = new App({ name: "cart-demo", version: "1.0.0" });
await app.connect();
const hostContext = app.getHostContext();
```

The same `App` instance provides the `toolresult` event, `updateModelContext` and `sendMessage`.